**Worked example: a slow Zoom meeting inside a React app**

Suppose a developer has embedded a meeting in a React web app with the Zoom Meeting SDK, and people joining from low-end laptops report that the page uses too much CPU. The Zoom plugin for Claude, kept in the `partner-built/zoom-plugin` directory of Anthropic's knowledge-work-plugins GitHub repository, covers this kind of problem in its reference "Web: Performance and CPU (Meeting SDK)". That reference treats common Meeting SDK web questions as matters of resource usage and rendering constraints, which gives the developer two places to look.

Expectations come into it early. Rendering several video streams in a browser is CPU-heavy, according to the reference, so the developer should set a realistic performance target. What the developer can control is the surrounding page, where the advice is to avoid extra DOM or layout work around the meeting container, the part of the page that holds the meeting.

Two practical checks apply directly to this app. Because it is built in React, the developer confirms that no state loop around the Zoom root is making the meeting container re-render constantly. Next the developer reviews the app's styles for global CSS resets that affect layout and cause expensive reflows, in which the browser recalculates the layout.

The affected laptops are constrained machines, so one more recommendation applies: the developer reduces unnecessary UI overlays and avoids heavy background effects.